Comparing what an organization pays senior engineers with market data is an example of compensation analysis, and a plugin in the Claude marketplace lists that kind of work among the things it can be used for. A user might type, in the listing's own words, "Benchmark our senior engineer compensation against market data." The plugin behind this example is Human Resources, which its listing describes as streamlining people operations.